An IT consultant keeps hearing the same request from clients who use AWS: just name the right way to set up Claude. He wants a short answer that he can reuse.

According to Anthropic's webinar "Enterprise Transformation with Claude on AWS: Paths to Production", no one answer fits every client: "There's no single path to running Claude on AWS." Anthropic says the choice depends on three things: what the compliance team needs, what the engineers are already using, and how many people across the company need access.

The consultant can reuse these as three questions for each client. The answers are then weighed against the four paths that the webinar walks through: Claude Platform on AWS, Claude on Amazon Bedrock, Claude Enterprise in AWS Marketplace, and Claude Desktop on Amazon Bedrock.